**Experiment protocol: choosing model and effort for a SQL-writing service on Claude**

**Goal.** Find the cheapest configuration that passes our query checker, which runs each generated query and compares the rows with known answers.

**Metric.** Cost per completed task. Per-token prices are not the basis for comparison.

**Candidates.** The newest models in Anthropic's cost measurements, ordered from lowest to highest cost and capability, are Claude Haiku 5.5, Claude Sonnet 5.5, Claude Opus 5.5 and Claude Fable 5.2, the frontier model.

**Steps.**

1. Begin with Claude Haiku 5.5. The work is high in volume and its outputs can be checked, which is the case for trying that model first.
2. Record pass rate and cost at the model's default effort, the per-request setting that trades cost against intelligence.
3. If quality is fine but cost is too high, lower effort on the same model. Restore it if quality falls.
4. If quality falls short although effort was never lowered, move one tier up and run that model at its default effort.
5. On the chosen model, compare two arms. Arm A runs everything at `high`. Arm B runs everything at `low` and re-runs only the checker's failures at `high`. In Anthropic's tests the second pattern cost about 40% less at the same pass rate.
6. Repeat the protocol whenever a newer model version appears, since an upgrade can push cost per task either up or down.

**Interpreting results.** The 40% figure, like Anthropic's other cost-optimization measurements, is internal and directional. It justifies running Arm B and does not guarantee the outcome, so the decision follows the numbers from our own queries.